An agent loses everything it learned each time its session is closed. Persistent memory, which lasts beyond a single session, is the answer taken up by one workshop on the Code w/ Claude 2026 program, where attendees do the work of wiring that memory onto a Claude agent. The title of that session is "Agents that remember."